The floor view in the daily-production-report skill of Anthropic's Claude for Manufacturing plugin is a schematic of the plant's own floor, with each machine's numbers placed where the machine stands. It leaves out three features: there is no click-through detail, no per-machine trend and no live status. Detail lives in the OEE (overall equipment effectiveness) table printed below the schematic, which carries the three OEE components for every machine. The schematic shows the state at the last export and says so.